**An agent composes a URL itself and cannot fetch it**

When an agent in Claude Managed Agents writes out a web address on its own, that address does not become fetchable. The same goes for links seen only in an attachment, in the system prompt, or in what `read`, `bash` or an MCP tool returned. Links in places such as a user's message text, `web_search` results or previously fetched pages do count. Anthropic introduced this restriction on October 7, 2026 to lower data exfiltration risk, and it governs the `web_fetch` tool.